**How many turns to measure when a router changes models**

All of them. Consider a router that hands an easy turn to Claude Haiku 5.5 and resumes on Claude Fable 5.1. If the history was edited at the handoff, that request shows no sign of it, since Haiku 5.5 cannot read Fable thinking and the Claude API drops such blocks before comparing earlier content. The evidence arrives later, as a 400 in `"error"` mode or `prefix_binding_mismatch` in `"drop_block"` mode. Finding preserved-thinking prefix breaks therefore calls for a scan of every turn.